**Do Zoom Phone Dashboard endpoints need write scopes?**

No write, update or delete scope appears among the 11 Zoom Phone Dashboard endpoints; all of them are mapped to granular OAuth scopes starting with `phone:read:`, in both an `:admin` and a `:master` variant. Retrieving call QoS, for example, uses `phone:read:call_qos:admin` or `phone:read:call_qos:master` through the endpoint "Get call QoS". This is the mapping in `granular-scopes.md`, the scopes reference of the partner-built Zoom plugin in the anthropics/knowledge-work-plugins repository.